Backups should be immutable, sit in a separate administrative domain, and rely on credentials independent of the production directory, with full restores tested on a schedule. Michael Moore gives this advice in his December 2026 Anthropic article for security defenders because ransomware operators have been seen actively going after backup infrastructure, along with identity services and virtualization management planes. That observation about ransomware targeting comes from Mandiant.